**Memory or a folder of files for Claude. I have to pick one, don't I?**

No, using both works. Claude's memory is the set of notes Claude takes on what you tell it and brings into later chats when memory is turned on. A folder of files that Claude can open is context you manage yourself. A workable split is to use memory for how you like to work and files for the details of each project. Each keeps its own chore when combined: read the memory from time to time, since Claude chooses what goes into it, and keep the files up to date, since they hold exactly what you put there.